**Choosing where to put auto mode trust configuration**

Who should a trust rule reach? For infrastructure that only you trust, use `~/.claude/settings.json`. To distribute trusted infrastructure to every developer in an organization, use managed settings. For automation that needs an override on a single invocation, pass inline JSON with the `--settings` flag or through the Agent SDK. These are the three places from which the classifier in Claude Code's auto mode, which screens tool calls, reads the `autoMode` settings block.